**Collector requirements for cloud sessions: what they enable**

The collector requirements for cloud sessions are the conditions an OpenTelemetry collector must meet to receive events from Anthropic's servers, including being reachable from the public internet at an `https://` URL with a hostname. If the collector meets them, Cowork sessions that run in the cloud, and chats in the unified Claude experience, can also send events to it. Under some compliance configurations, such as the HIPAA configuration, neither these sessions nor these chats send events. Cowork monitoring is available on Team and Enterprise plans.